# Code review: a deploy tool in an agent that uses async tools

The agent runs on the Claude Messages API. Its `run_tests` tool is async: the application replies with `status: "running"` and sends the outcome in a later `tool_result`. The pull request adds this Python function behind a `deploy` tool:

```python
def deploy(tool_input):
    if tool_input["tests_passed"]:
        push_build(tool_input["target_url"])
```

**Comment 1: the check trusts Claude.** `tests_passed` is whatever Claude concluded from the conversation. For a risky step such as a deploy, refund or payment, the main safeguard has to be our own code. We shouldn't depend on how Claude reads a tool result to stop the deploy.

**Comment 2: that reading can be wrong.** During the test run, a build log returned by another tool could contain text that looks like a passing report. Claude sometimes accepts such text as the running call's real result, and the API can't block that.

**Comment 3: use records from the test system.** Refuse the deploy until our records say that the check passed. The test system itself should write those records. Claude's input and text relayed by tools must not.

**Comment 4: `target_url` comes straight from the call.** Take an ID and look up the URL on our side, or compare it against a list that we keep.

Suggested revision:

```python
def deploy(tool_input):
    build_id = tool_input["build_id"]
    if not test_records.passed(build_id):
        return "Refused: no passing test run is recorded."
    push_build(targets.url_for(build_id))
    return "Deployed."
```

Here `test_records`, `targets` and `push_build` are application code.